**Machines that stop constantly but only briefly: those are the hard ones to fix, correct?**

The Claude for Manufacturing plugin takes the opposite view. Its breakdown-diagnosis skill has a bad actor mode that ranks assets by downtime minutes and by failure frequency. There, high frequency with low minutes means chronic small stoppages, which the skill calls usually more fixable than an asset with one or two catastrophic failures.

The cause is often a PM (preventive maintenance) interval, an adjustment, or a design issue that everyone has learned to live with. An asset that scores high on both minutes and frequency is a different case: the skill calls it the genuine bad actor and the easy decision.